**50,000 characters: the accessibility tree limit in the browser toolset**

Fifty thousand characters is the most that a single accessibility tree read can return in the browser toolset of the Claude Platform's beta Messages API. A page large enough to go past that limit calls for a narrower request, either rooted at a specific element through `ref` or reduced in levels through a lower `depth`, whose default is 15. The tool subject to this 50,000-character cap is `read_page`. An input that applies both kinds of narrowing looks like this:

```json
{ "ref": "ref_7", "depth": 8 }
```